**Listing switchable models from an Agent SDK app**

An app built on the TypeScript Agent SDK can find out which models its session may switch to by calling `supportedModels()`. The list is useful after a failed switch. When a named model can't be confirmed to exist, the session doesn't stop; it continues on the model it was using before, and `setModel()`, the Agent SDK method that requested the change, fails with the message `Model '...' not found`.